A hotel concierge app streams Claude's replies to guests using Amazon Bedrock's `InvokeModel` family of calls. One hotel chain now has its own Bedrock project, and the developer must say which project and which client each call belongs to.

The chain uses Enterprise Frontier Safeguards (EFS), under which retained prompts and responses go to customer-controlled storage. For `InvokeModel` and its streaming version, the two IDs travel separately: the project ID is sent in the `X-Amzn-Bedrock-ProjectIdentifier` header, and `user_profile_id`, which identifies the end customer to Anthropic, is sent in the body.

The rule also covers the Anthropic SDK, because its `bedrock-runtime` client calls `InvokeModel`. The SDK's workspace ID argument does not name the project. In Python, the header is passed to `client.messages.create` like this:

```python
extra_headers={"X-Amzn-Bedrock-ProjectIdentifier": "proj_abc123def456"},
```

A request naming no project can be served without EFS and show no error.